Seven days ahead is the default window for the meeting prep briefing, and a user who needs a different period can pass a date range instead. The instruction that applies this choice has Claude retrieve meetings in these terms:

```
scheduled for the next 7 days (or the date range specified in "$ARGUMENTS")
```

Here `$ARGUMENTS` carries the range the user gave. This behavior comes from the weekly-brief command of the Common Room plugin, a partner-built entry in Anthropic's knowledge-work-plugins GitHub repository.